`DISABLE_TELEMETRY` and `DO_NOT_TRACK` are environment variables that turn off feature-flag evaluation in Claude Code, but when you set only one of these, Remote Control stays available. The exception is an organization that requires Trusted Devices, where you must unset the variable to use Remote Control. Running Remote Control with either variable set needs Claude Code v2.1.283 or later, or v2.1.304 or later in the Claude Desktop app.